**We added a second signing key to our JWKS without giving it a `kid`. We aren't signing with it yet, so it can't affect our Claude Platform OAuth client assertions, can it?**

It can. In Claude Platform OAuth (beta), every signing key in your JWKS (your key set) must have a `kid`, or key ID, and a single key lacking one makes the entire set unusable. Give the new key a `kid`.

Two related rules apply to the client assertion, the JWT that authenticates your app to `auth.claude.com`. The `kid` in its header has to name a key in your JWKS. And when that key declares an `alg`, the value must be the algorithm that actually signed the assertion.